"Needs you" is the part of the inbox-manager digest that lists emails requiring the business owner's own action; inbox-manager is a skill in Anthropic's Small Business plugin. Items there are ranked by consequence, and each one gives the ask in a single line along with what happens if it waits. The skill tells Claude that needs-you items always go first. Its reason, in its own words: "Chronological order buries the item that matters."